**The names behind Anthropic's addendum and its clauses**

Anthropic's Commercial Terms of Service, which relate to commercial products such as the Claude API and Claude for Work, automatically take in an addendum on data processing, and that addendum brings a set of contractual clauses with it. The addendum's full name is the Data Processing Addendum, written as DPA. Its accompanying clauses are the Standard Contractual Clauses, written as SCCs.